**How Claude runs plan-zoom-product, step by step**

The `plan-zoom-product` skill, part of the partner-built Zoom plugin in the anthropics/knowledge-work-plugins repository, picks the Zoom surface (the Zoom product or interface to build on) for a use case. Its documented usage is:

```text
/plan-zoom-product $ARGUMENTS
```

The skill's frontmatter describes the expected argument and also marks the skill with `user-invocable: false`:

```yaml
argument-hint: "<product idea, app type, or integration goal>"
user-invocable: false
```

The workflow gives Claude six instructions in a fixed order.

1. **Find the goal.** Claude identifies what the user actually wants to accomplish.
2. **Classify the problem.** The categories are automation, embedded meetings, custom video, in-client app behavior, event delivery, AI tooling, and support/phone/contact-center work.
3. **Clarify only when needed.** If the request is ambiguous, Claude asks one short clarifying question before it locks the recommendation.
4. **Recommend.** Claude names the primary Zoom surface and lists the minimum supporting pieces.
5. **Account for the alternatives.** Claude explains why the options it rejected are worse for this particular case.
6. **Plan.** The answer ends with a concrete next-step plan.

Step 3 is the only conditional step. It applies to ambiguous requests, and it sits ahead of the recommendation, so the question is asked while the choice of surface is still open.